`bundle add anthropic dotenv mcp` installs the three dependencies of the Ruby client in the Model Context Protocol (MCP) "Build an MCP client" tutorial. It runs inside a new `mcp-client` directory, after `bundle init` has created a Gemfile. The main file, `client.rb`, is created last. On macOS and Linux the full sequence is:

```bash
mkdir mcp-client
cd mcp-client
bundle init
bundle add anthropic dotenv mcp
touch client.rb
```

Windows PowerShell uses the same commands except the final one, which becomes `new-item client.rb`.